**The creator left and an Owner can't unshare their artifact**

If a departed colleague's Claude artifact is missing from Published artifacts in Organization settings > Artifacts, it may be a legacy artifact, a type that list omits. Nobody but the creator can unshare one, and handing it over to another person isn't possible. Re-adding the creator under the same email address lets them do it. Enterprise plans have a second route, using the Compliance API to permanently delete the chat in which the legacy artifact was made.